Samuel supports an internal billing service and is asked how the credential stored for it in a Claude Tag Bundle authenticates. He wants to check the scheme and the header name without hunting down whoever created it.

List Bundle Credentials, a beta Claude Tag organization endpoint of the Claude API (`GET /v1/organizations/claude_tag/bundles/{bundle_id}/credentials`), shows this in a credential's `auth` object. In Anthropic's example response, the credential named "Internal billing API" has:

```json
"auth": {
  "headers": [
    {
      "name": "Authorization"
    }
  ],
  "type": "bearer"
}
```

The `type` is `"bearer"`, and the `headers` array lists only a header name, `Authorization`, with no value beside it. From such an entry, Samuel learns the scheme and the header involved. The token itself stays out of the response, because this endpoint returns no secret.